**While streaming through Claude's tool runner, could a schema mismatch show up as an API error rather than a normal ending?**

It can when a message thread is involved. Where message threads are available, the tool runner (the beta helper in Claude's SDKs that automates the tool-calling loop) uses one by default. In the rare case that output doesn't match your schema, some streams in a thread end with an API error.

That's in addition to the usual signal: on models later than Claude 5.5, the stop reason `schema_enforcement_failed` can mark the mismatch on the final message. Streaming code should account for both endings. A thread is the default rather than a requirement, and the runner can also be run without one.